# Annotated shell history: getting `ant` running with an API key

The commands below come from a macOS developer preparing to try Claude Managed Agents (beta) on the Claude API. Each note explains what the line does and what condition comes with it.

```bash
go install github.com/anthropics/anthropic-cli/v2/cmd/ant@latest
```

This installs `ant`, Anthropic's CLI, from source. It needs Go 1.26.11 or later. A developer without a suitable Go version has two other installers: `brew install anthropics/tap/ant` uses Homebrew on macOS, and `curl -fsSL https://platform.claude.com/install/ant.sh | sh` works on macOS, Linux and WSL.

```bash
export PATH="$PATH:$(go env GOPATH)/bin"
```

`go install` writes the binary to `$(go env GOPATH)/bin`. That directory was absent from this developer's `PATH`, so the line adds it. Someone whose `PATH` already includes the directory can skip this step.

```bash
export ANTHROPIC_API_KEY="sk-ant-..."
```

Here the developer chose a Claude API key, created beforehand, as the alternative to signing in with the CLI. No extra wiring is required, because the Claude SDK and the `ant` CLI both read `ANTHROPIC_API_KEY` automatically. The setting lasts for the current shell session only. Making it apply to every new shell is a separate configuration step.

The last entry is typed into Claude Code and is not a shell command:

```text
/claude-api managed-agents-onboard
```

It asks Claude Code to set up a Managed Agents agent on the developer's behalf.